An online bike shop's support bot unlocks a refund function only after it finds the customer's order. The code does this by adding an entry to `tools` partway through the chat. On Claude Fable 5.2, the next request returns a 400 error, because the prefix check fails when `tools` changes ahead of thinking blocks that the model already produced.

Mid-conversation tool changes, a beta feature, solve this. The bot adds or removes tools in a `role: "system"` message and leaves `tools` untouched, which helps keep the history append-only.

Send the `inline-tools-2026-09-15` beta header on the Claude API, Claude Platform on AWS, Claude Models on Google Cloud (Anthropic managed) and Microsoft Foundry. A second header, `mid-conversation-tool-changes-2026-07-01`, works for changes that name a tool by reference, on the platforms that support it.